`platform_file_deleted` is a compliance activity type that the Claude API returns from `GET /v1/compliance/activities`. The activity is logged when a file is deleted via `DELETE /v1/files/{file_id}`, and it takes the form of a `PlatformFileDeleted` object. Its `file_id` string is the tagged ID of the deleted file. The object also includes `actor`, plus optional `id`, `created_at`, `organization_id` and `organization_uuid` fields.